**Q: I assumed the workshop's SRE agent fixes the outage by itself and rolls back the bad deploy. Is that what I'm building?**

No. In the SRE agent breakout of Anthropic's `agent-sdk-workshop`, the agent's job is to tell the human on-call what to do. The scenario hands it three clues. The checkout service is alerting on error rate, a deploy went out 20 minutes ago, and a runbook exists that covers exactly this situation. The agent has to connect those dots and report back to the person on call. The intended end of the investigation is a rollback recommendation, which the human receives as advice.